45 CFR 46.103(b)(5) is cited in the NIH/FDA protocol template that comes with Anthropic's clinical-trial-protocol skill. As the template describes it, the regulation applies to institutions engaged in human subjects research conducted or supported by the Department of Health and Human Services (DHHS). Those institutions must have written procedures for ensuring prompt reporting of any unanticipated problem involving risks to subjects or others. The reports go to the Institutional Review Board (IRB), appropriate institutional officials, and any supporting department or agency head.